**Checking an external key config against your KMS in the Claude API**

An organization that wants to confirm its external key config works with its own KMS (key management service) can have the Claude API test it. The request is an HTTP POST to the External Key's path under `/v1/organizations/external_keys/`, followed by `/validate`. This operation is named Validate External Key, and its full route is:

```
POST /v1/organizations/external_keys/{external_key_id}/validate
```